A freelance developer juggles about twenty Claude Code sessions for different clients and scrolls through the list each time she needs the one called "invoices".

The agents view has faster navigation for her. Claude Code 2.1.288, released on October 2, 2026, added Ctrl+F to find a session by name and Alt+↑/↓ to jump between groups in the agents view. Both shortcuts, and rename, can be rebound in keybindings.json if they clash with her habits.

That release also changed what Enter does during a search. With Ctrl+F search or the `n:` filter, which matches session names and tasks, Enter opened the session whose name matches best instead of the top row. She presses Ctrl+F, types "invoices" and hits Enter, or she types this filter and hits Enter:

```
n:invoices
```

The best name match opens even when it is not listed first.